Mei manages admissions for a language school. Most of her day happens in the browser: typing similar details into the same web form again and again, answering email, and skimming long articles. After each website update she also clicks through the whole enrollment flow to check that it still works.

Claude in Chrome fits this routine. It is a browser extension that adds Claude as a sidebar in Google Chrome, where it can observe what she is working on and take actions directly within the browser. It is best for web research, email management and browser automation.

Mei can have it automate the repetitive forms, draft email responses or help manage her inbox, and summarize articles, research papers or web pages while she browses. It can also test website features or navigate a multi-step workflow without her clicking through each step manually.